Some work leaves the Claude Tag API and goes to an organization owner in claude.ai. One such job is switching a channel or workspace onto or off a restricted runner pool, which the API refuses with `400` `runner_pool_restricted`. Another is deleting a Bundle credential in an organization that isn't able to use the credential endpoints; that attempt fails with `403` `claude_tag_credentials_not_enabled`. In both situations, ask an owner to make the change there. The Claude Tag API is a beta available to Claude Enterprise organizations only.